**Can I turn on `compact_20260112` and let the SDK thread helper deal with the rest, like it does for expired threads?**

Not quite: compaction at a token threshold needs handling in your code. Message threads (beta) accept one form of that edit on the Claude API, Claude Platform on AWS, and Claude in Microsoft Foundry. After a response with `stop_reason: "compaction"`, the helper's next turn gets a 404. The helper then either stops using `thread` or replays the full conversation, compaction block included, in a new create request. Because that replay has messages before the block, the API might not store it, and then the helper replays on every turn or stops using `thread`. To send only the summary, start a new thread whose `messages` is one `assistant` message containing only the block, if its `content` isn't `null`.